Questions and answers written to test an MCP server are stored together in an XML file. Every question goes in a `<question>` element beside its `<answer>`, the two are wrapped in a `<qa_pair>`, and all pairs sit inside a single `<evaluation>` root.

```xml
<evaluation>
   <qa_pair>
      <question>Search for issues labeled as "bug" that were closed in March 2024. Which user closed the most issues? Provide their username.</question>
      <answer>sarah_dev</answer>
   </qa_pair>
   <qa_pair>
      <question>Find the repository with the most stars that was created before 2023. What is the repository name?</question>
      <answer>data-pipeline</answer>
   </qa_pair>
</evaluation>
```

This layout is the output format defined in the evaluation guide of Anthropic's mcp-builder skill, in the anthropics/skills repository.